# Troubleshooting: a Claude Code setup script runs when you don't expect it, or doesn't run

The setup script is the Bash script a Claude Code cloud environment runs before Claude Code launches. Its results are normally saved in the environment cache, a filesystem snapshot that lets later cloud sessions skip the script.

**Symptom: an edited script had no effect on an existing session.**
In an Anthropic-hosted environment, a VM that is restored after sitting idle doesn't execute the setup script. Only a VM that was reclaimed and rebuilt picks up the edit. Start a new session, or run the new commands directly in the current one.

**Symptom: the script ran again although the environment was cached earlier.**
The cache is being rebuilt. Typical triggers include a changed setup script, a changed list of allowed network hosts, and cache expiry, which comes after roughly two days.

**Symptom: new sessions keep starting slowly.**
Look for `with-network-secrets` in the script. This prefix gives a command access to the environment's network secrets (keys or tokens saved per host), and a script containing it can run again in every new session instead of being skipped. Also check total runtime, because setup longer than roughly five minutes isn't cached.

**Symptom: a tool from a private registry is missing.**
Some sessions start without the `with-network-secrets` command. A script written defensively skips the install in that case:

```bash
if command -v with-network-secrets; then
  with-network-secrets npm install -g @example/cli --registry https://npm.example.com
fi
```

When the command exists, the install uses the secret stored for `npm.example.com`. When the install was skipped, ask Claude to try the same install command in the session without the `with-network-secrets` prefix.